After each generation, Hana opens the HTML that her bakery-website script got from the Claude API and swaps out Roboto or Open Sans by hand. A standing instruction in the system prompt can replace that chore.

The Claude Cookbook guide "Prompting for frontend aesthetics" (October 21, 2025) includes a typography-only prompt, a block that guides fonts and no other design dimension. It starts from the premise that typography instantly signals quality, and it names the generic fonts to exclude: Inter, Roboto, Open Sans, Lato and default system fonts. Its opening lines are:

```text
<use_interesting_fonts>
Typography instantly signals quality. Avoid using boring, generic fonts.
**Never use:** Inter, Roboto, Open Sans, Lato, default system fonts
```

Hana appends the whole block, with its closing `</use_interesting_fonts>` tag, to her base system prompt after a blank line. The guide's Python SDK notebook does the same with `claude-sonnet-5-5`.